A portfolio manager reading the first page of a new report on an industrial stock notices letters after the years in the bottom table. She wants to be sure which columns are reported results and which are forecasts.

If the report follows the template in the initiating-coverage skill, from the equity-research plugin in Anthropic's anthropics/financial-services repository, the letters tell her. The Page 1 financial and valuation metrics table covers five years, and its header row reads:

```
[Year-3]A   [Year-2]A   [Year-1]A   [Year]E    [Year+1]E
```

The suffix "A" marks actual or historical years, and "E" marks estimated or projected years. The first three columns are therefore historical. The last two, the current year and the next one, are projections.